Curious what prompt sits behind Claude Fable 5.1 when people use it through claude.ai or the Claude apps? The text is published, and it can be read in the release notes of the Claude Platform documentation. Its stated scope is claude.ai and the Claude apps, and it is specific to this model version. Open the Claude Fable 5.1 system prompt page at https://platform.claude.com/docs/en/release-notes/system-prompts/claude-fable-5-1 to read it.